**Timeline of owner approvals in a canva-creator campaign**

The canva-creator skill in Anthropic's small-business plugin executes an approved brief in gated stages. The owner's decisions arrive in this order.

**Pre-flight.** Before Stage 1 begins, the skill shows the generation budget, meaning the total number of Canva designs, and waits for approval.

**Checkpoint 1.** The owner approves the posting calendar. This checkpoint is never skipped; generating before the calendar is approved is the largest source of wasted work in the skill. Email rows get no Canva calls, and the calendar's `Path` column is checked again ahead of every API call.

**Checkpoint 2.** Design generation ends once the owner has picked one design per calendar row. A request to regenerate applies to that one candidate only.

**Checkpoint 3.** After Stage 4 places captions under social rows and full emails under email rows, the owner flags rewrites by date and describes the change. The loop repeats until approval.

**Final checkpoint.** A text summary appears, and beside it, never in its place, an HTML artifact. The artifact shows the calendar as a table, a per-channel status pill on each row (scheduled / drafted / handoff), and a staged-post panel per row containing the approved caption or email copy and its export PNG link.

**Closing offer.** The skill suggests the most relevant next step, usually "is my marketing working?" (`growth-pulse`) once posts start going out. It may add "make the content" (`social-content-engine`) for the standing calendar or "my ads" (`ad-manager`). Three offers is the maximum, and anything declined that session is not offered again.